**Q: Risk analysis done. What are my choices now, per the Bio-Research plugin?**

Phase 8, Revised Project Plan, of the risk assessment skill in Anthropic's Bio-Research plugin lays out three options, and Claude is directed to help create the revised plan from the risk analysis.

**Option A, de-risk the current plan:** reorder experiments so that high-risk assumptions are tested early, add complementary approaches, and design multiple-candidate strategies.

**Option B, reframe the project:** adjust the scope while maintaining impact, change the biological system, or modify the technical approach.

**Option C, pick a different project:** this applies when the honest answer is "This has too many miracles."

Option A keeps the project and changes how it is run, Option B changes what the project is, and Option C leaves it.